A monthly summary of Zoom usage can be built from the daily report alone. Adding up `meetings`, `meeting_minutes` and `participants` over every item in `dates` yields three totals. Dividing `total_meeting_minutes` by `total_meetings` yields the average duration, with 0 used if `dates` is empty, and the busiest day is whichever has the highest `meetings` value. With `daily` holding the report, those last two figures look like this:

```javascript
averageMeetingDuration: daily.dates.length > 0 
  ? daily.total_meeting_minutes / daily.total_meetings 
  : 0,
peakDay: daily.dates.reduce((max, d) => 
  d.meetings > max.meetings ? d : max, { meetings: 0 }
)
```

The lines belong to `getMonthlyStats`, in the Zoom plugin's "Usage Reporting & Analytics" guide.